**When the Claude API skips a thinking block that the current model can't read, does it edit my stored messages or count that as altering the history?**

Neither happens. On models with preserved thinking, such as Claude Fable 5.1 and Claude Opus 5.5, the API never changes your messages, and the drop applies only to that request. A dropped block also isn't treated as a change to the conversation, which matters because thinking blocks are tied to everything before them. As a result, the blocks from both models stay valid when you switch away and return, and the original model reads its own blocks again. The only way a model switch loses reasoning permanently is if your code removes the blocks.